**`/chat/spaces/{spaceId}/admins`**

`/chat/spaces/{spaceId}/admins` is the Zoom Team Chat API path for changing who administers a shared space. A POST promotes members of the space to administrators, under the operation ID `promoteSpaceMembers`. A DELETE demotes administrators to members, under `demoteSpaceAdmins`. Both calls belong to the Shared Spaces tag in the Zoom plugin's Team Chat reference.

```
POST   /chat/spaces/{spaceId}/admins  promoteSpaceMembers
DELETE /chat/spaces/{spaceId}/admins  demoteSpaceAdmins
```